Owen, an IT lead at a small manufacturer, has a supplier's documents scattered between his downloads, his desktop and an old shared directory. He wants Claude to read them all together and to leave its results somewhere he can find them.

Claude Cowork handles this with a working folder. Owen drags the vendor's SOC 2 report, questionnaire responses, DPA and MSA, and his company's risk framework into one folder on his machine, then gives Claude access to it in the Claude desktop app. The folder might look like this:

```
Vendors / Northwind / risk-review
  northwind-soc2-type2.pdf
  security-questionnaire.xlsx
  northwind-dpa-and-msa.docx
  vendor-risk-framework.pdf
```

Claude reads from that folder and writes the scored memo and the mitigation list back to it, so the inputs and the results end up in one place.